`$defs` and `definitions` hold reusable schemas, and Claude structured outputs support both along with `$ref`, which points to them. Two uses return a 400 error. One is an external reference, for example `'$ref': 'http://...'`. The other is a recursive schema built with `$defs` or `definitions`. These limits are shared by JSON outputs and tools with `strict: true`, and some rules and limits differ on Claude 5.5 and earlier models.